A theater ticketing company tried a beta feature on its bulk show-synopsis job, then decided to roll back. The developer removed `.beta()` from the client call and the `.addBeta(...)` line, dropped the `Beta` prefix from the result types, and considered the Java file done. One leftover remains at the top of it.

In the Claude Java SDK, the Message Batches API (asynchronous Messages API requests) has beta and non-beta params classes with identical names. Reading `BatchCreateParams` in a method body doesn't reveal which one is meant; the import settles that. The rule is to import the class whose package matches the client path:

```java
// for client.messages().batches()
import com.anthropic.models.messages.batches.BatchCreateParams;

// for client.beta().messages().batches()
import com.anthropic.models.beta.messages.batches.BatchCreateParams;
```

A file picks one of these lines. The synopsis job now calls `client.messages().batches()`, so it needs the first import, the one without `beta` in the package.